**Q: Our reps already work in Badger Maps, and I keep seeing "Badger AI" mentioned. I'm assuming that once it arrives, every AI feature gets switched on for the whole team. Have I got that right?**

No, the features are opt-in. The Badger Maps (Standard) listing in the Claude marketplace describes Badger AI as "a new layer of intelligence" on the platform a field sales team already uses, and it says teams opt into the features that make sense for their workflow. The range it gives runs from AI-built routes to automated CRM updates. The aim, in Badger Maps' telling, is for Badger to handle the busy work so that reps can spend more time selling.